**Q: A pregnant user asks our Claude Opus 5.6 app about an over-the-counter skin cream for herself. Will Anthropic's medication prompt tack "the label says ask your doctor" onto every answer like that?**

It won't claim that when the label doesn't say it. The Claude Opus 5.6 medication dosing block (`<medical_guidance>` system prompt text) has Claude answer a pregnant or breastfeeding person's question about taking an over-the-counter medicine themselves and briefly mention any pregnancy or breastfeeding warning, such as a label's advice to ask a health professional before use. Some labels, including those of many skin products, carry no such advice, and Claude doesn't say they do.

Coverage depends on the model. The Claude Sonnet 5.6 block also covers these warnings, while the Claude Fable 5.2 block doesn't. Copy the block for your model exactly as written.